# Troubleshooting refusals in the Anthropic Terraform provider (features from version 0.2.0)

These entries cover refusals tied to features that the Anthropic Terraform provider added in version 0.2.0 (2026-12-15).

**"'inference_data_privacy' is not a valid field."**
The API gives this answer to a write when `efs-2026-10-01` is absent from `betas`. List it on the resource, on the data source or in the provider block. The same omission makes a read leave the block out. When the value is added to the resource's `betas` afterward, that plan marks `inference_data_privacy` as known after apply, and the apply reads it.

**`inference_data_privacy` can't be set on `anthropic_beta_workspace`.**
Look at the credential. An Admin API key can't set it; an OAuth token can, and so can an API key belonging to a user or a service account.

**The API refuses `async_tools = { enabled = {} }` on `anthropic_beta_deployment`.**
This happens if a model that the agent can use lacks support for async tools. Each item of the `anthropic_models` data source shows support as `capabilities.async_tools.supported`.

**"Resource belongs to another organization"**
`plan`, `apply` and `destroy` stop with this message after `organization_id` and the credentials are changed to another organization. State stays as it was. Earlier, Terraform dropped organization-level resources such as workspaces from state and created them again in the new organization. There are two ways forward:

- Use the first organization's credentials and `organization_id` again.
- Run `terraform state rm`, then create or import the resource in the new organization.

The check isn't possible when `organization_id` is `unchecked`, for RBAC groups and their members, or for a resource that an earlier version created and nothing has updated since.